A hobbyist named Tomás is building a trivia assistant for his pub quiz nights. He wants it to answer settled questions from memory and look things up only when it is unsure or when the event may not have happened yet.

The Claude API handles this with `tool_choice={"type": "auto"}`, which lets Claude decide whether to call a tool, combined with a system prompt that spells out the rules. The Claude Cookbook "Tool choice" notebook (published May 15, 2024) steers a developer-defined demo tool named `web_search` on `claude-haiku-5-5` with these instructions:

```
Answer as many questions as you can using your existing knowledge.
Only search the web for queries that you can not confidently answer.
If you think a user's question involves something in the future that hasn't happened yet, use the search tool.
```

Tomás passes the text as the `system` argument of `client.messages.create` in the Anthropic Python SDK. The notebook's prompt also includes a line stating today's date.